**Who needs to add cloud resources on Claude Platform**

Whether a company has cloud work ahead after accepting the EFS terms depends on what it plans to use. Adding cloud resources is the next setup task for those adopting Enterprise Frontier Safeguards, Anthropic's beta program on Claude Platform. Others can go without providing their own storage bucket, even though they accepted the same terms and see the same **Configure** label in the Claude Console. That second case describes companies using only Enterprise Data Controls.